Dana maintains internal tools at a furniture maker and has four requests for MCP servers that staff will reach through Claude: a staff handbook search, meeting room booking, a lookup of each salesperson's own targets, and blog publishing for the marketing team only. None is safe for the public, so each needs sign-in.

The deciding question is whether any tool needs to know who the user is. OAuth, which lets each person sign in with their own account, is the choice if any tool needs to record who did something, show a person's own data, or be limited to some members of an organization.

Room booking records who booked, the targets lookup shows personal data, and publishing is limited to one team, so all three need OAuth. The handbook search can use an API key, which takes less setup.